**MuData errors with scvi-tools**

MuData errors are one of four known compatibility issues in the scvi-tools environment setup reference of the bio-research plugin (anthropics/knowledge-work-plugins on GitHub). MuData is the data format that the MultiVI model uses, and its support comes from the `mudata` Python package. According to the reference, the errors affect mudata versions below 0.2, and the solution is to install 0.2.0 or newer:

```bash
pip install mudata>=0.2.0
```